**Our team rule is that someone looks at every change before an agent applies it. Would `auto` satisfy that?**

It would not. In Claude Managed Agents (beta), the `auto` permission policy leaves the decision to the server, which can allow a call, deny it, or ask you. A call that the server allows isn't reviewed by any person, and its effects might not be reversible. For that reason, `auto` is not a human checkpoint.

The policy that matches your rule is `always_ask`, under which each call waits for your approval. Configure it on every tool whose calls a person must review before they run, by setting that tool's `permission_policy` to `{"type": "always_ask"}`. A `configs` entry does this for one tool, and a toolset's `default_config` does it for the whole toolset.